**What Desktop's `/resume` does to the original CLI session**

`/resume` in a local session of the Claude Desktop Code tab continues a Claude Code CLI session in the app with its full conversation and context. Desktop works on the same session rather than on a copy. As a result, this terminal command still finds the session afterwards:

```bash
claude --resume
```

The session should be closed in the terminal before Desktop picks it up.